Picture an async Python worker that keeps a large number of Claude API requests in flight at once. For performance under that kind of load, the Anthropic Python SDK offers aiohttp as an alternative to its default httpx2 backend. The change has two parts. First, install `anthropic[aiohttp]`. Second, set the `http_client` argument of `AsyncAnthropic` to `DefaultAioHttpClient()`.

```python
from anthropic import AsyncAnthropic, DefaultAioHttpClient

async def worker():
    async with AsyncAnthropic(http_client=DefaultAioHttpClient()) as client:
        ...
```